**Does a failing fallback model end the chain?**

On non-streaming Claude calls, it does in five languages. Go, PHP, Java, TypeScript and Python raise the error from the failed retry, so later fallback entries never run. Ruby and C# carry on to the next entry, then part ways at the end of the list: Ruby hands back the refusal, whereas C# raises the last entry's error. (A 400 on a retry with a credit token can earn one tokenless resend first in C#, Go and PHP.) These are per-SDK rules of the beta client-side refusal fallback middleware.